To review how an airline-baggage assistant handled a test conversation, a QA engineer runs one command for the traveler's messages and another for the agent's, then merges the two outputs in an editor.

A single command covers both sides. In the `ant` CLI, `ant beta:sessions:events list` accepts `--type` more than once, and each occurrence names one event type to list. For a Claude Managed Agents session, `user.message` is the type for what the user sent and `agent.message` is the type for the agent's messages.

```bash
ant beta:sessions:events list \
  --session-id session_01JZCh78XvmxJjiXVy3oSi7K \
  --type user.message \
  --type agent.message \
  --format auto
```

She runs it once the agent has replied. `--format auto` overrides the interactive explorer that list commands open by default in a terminal.